**I'm logging events from Claude Managed Agents and found an `evaluation` field I don't recognize on `agent.mcp_tool_use`. Where did it come from?**

It arrived on September 10, 2026, together with a new permission policy called `auto`. Under `auto`, the server evaluates each agent tool call or MCP tool call and picks one of three outcomes: it runs the call, denies it, or pauses for your approval. The `evaluation` field reports how a given call was evaluated. It sits alongside `evaluated_permission`, and it appears on two event types, `agent.tool_use` and `agent.mcp_tool_use`. Since `auto` can still pause a call, keep your approval handling in place when you adopt it.